# Pull request description: inline the sentiment schema and send it untouched

**What this changes.** Our review tagger calls `claude-opus-5-6` through the Claude TypeScript SDK with structured outputs, the API feature that makes the response follow a JSON schema. The schema used to be imported from another file. It now lives beside the call, declared with `as const`.

```typescript
import { jsonSchemaOutputFormat } from "@anthropic-ai/sdk/helpers/json-schema";

const client = new Anthropic();

const response = await client.messages.parse({
  model: "claude-opus-5-6",
  max_tokens: 1024,
  messages: [{ role: "user", content: "Tag this review: The kettle leaks. I want a refund." }],
  output_config: {
    format: jsonSchemaOutputFormat(
      {
        type: "object",
        properties: {
          sentiment: { type: "string" },
          wants_refund: { type: "boolean" }
        },
        required: ["sentiment", "wants_refund"],
        additionalProperties: false
      } as const,
      { transform: false }
    )
  }
});
```

**Why inline it.** An imported or generated schema leaves `parsed_output` typed as `unknown`. With `as const`, TypeScript works out the type from the schema, here `{ sentiment: string; wants_refund: boolean } | null`, so our hand-written interface is deleted.

**Why `{ transform: false }`.** We want the request to carry the same schema that reviewers read in the diff. Left without a second argument, the helper would transform the schema first. The schema sets `additionalProperties` to `false` on its object, as every object needs. Anyone extending it should avoid unsupported features, because those return a 400 error.

**Why no new dependency.** `jsonSchemaOutputFormat()` lets `parse()` take a plain JSON schema, so Zod stays out of the project.

**Note for reviewers.** The API returns output that conforms to the schema, yet this helper never validates the response on the client. Rules that the API doesn't support, such as `minimum`, have to be checked in our own code.